MCP Apps, the open Model Context Protocol extension that lets a server bring its own interface into AI applications, mainly appeared in Claude as interactive views in the conversation until November 10, 2026. With that day's update, Claude supports more of the extension, such as app tools, along with embedded sites. As a result, a developer's full app can run inside Claude. Anthropic released support for these capabilities in public preview for developers.